Before members of a Team or Enterprise organization can have Claude automatically check its Claude Science analyses, an Owner has to allow it, since the organization default is off. Members then opt in individually; those who do consume usage faster, and the organization's spend can rise. The Owner's switch is at claude.ai/admin-settings/claude-science, under **Organization settings > Claude Science**, and is labeled **Auto-review for Claude Science sessions**.